**My message builder insists every request end on a user turn. Will that break continuing a paused server-tool turn?**

It conflicts with how the continuation is built, so add an exception. After `stop_reason: "pause_turn"`, which the Claude Messages API returns when its server-tool loop hits the iteration limit, the next request's final message is the `assistant` one. Nothing from the user follows it.

Assemble it from the earlier messages plus the paused response's `content`, unchanged. A `server_tool_use` block that has no result block stays in that content. Pass the same `tools` as in the paused request, and return the container ID if the response included a `container`. These steps are for requests without Resumable Messages; with that beta enabled, continue using the resumption token.